During large online book-club sessions, a moderator wishes she could fix a mistyped chat post or remove one while the Zoom call is still going. A friend who codes offers to build a small tool and looks for the right permissions. The granular OAuth scopes reference in the Zoom plugin, a partner-built Claude plugin in Anthropic's knowledge-work-plugins repository, lists two endpoints for live meeting messages under in-meeting features:

```
meeting:update:live_meeting_chat_message   update a live meeting message
meeting:delete:live_meeting_chat_message   delete a live meeting message
```

They share the resource name `live_meeting_chat_message` and differ in the action, so editing and deleting each have their own scope. Both are also listed with an `:admin` variant, `meeting:update:live_meeting_chat_message:admin` and `meeting:delete:live_meeting_chat_message:admin`. Neither is listed with a `:master` variant.